The maintainer of a recipe app's content pipeline wants her servers to skip the connection pooler before an upgrade. She runs self-hosted Claude Managed Agents on Kubernetes behind PgBouncer in transaction mode, a mode she has to leave before installing 0.20.0. Her worry is that rolling back would put the pooler in the path again.

A direct connection is one of the two ways to leave that mode, the other being session mode. After allowing 58 connections per server (29 on Docker Compose), she changes the servers' connection string so that it targets the database itself. On Kubernetes that setting is `database.url`.

She edits the files of both releases, old and new, which means a rollback also connects directly. She then applies the change only to the release currently running. Once any restart finishes, she starts a session to check the servers.